A prompt rewrite or model migration next quarter can only be measured if the test cases used today still exist then. Production transcripts that a team will be forced to delete break that chain, because the eval disappears along with them. Given the choice between real data that cannot be kept and synthetic cases that can, the `/claude-api build-eval` workflow for Claude applications considers the synthetic set the better one.